**Q: Can I change how errors and tool results are worded in anthropics/commerce-agents for my own deployment?**

Yes, through the `executor_class=` argument. It takes a subclass of the role's executor, the component that every tool call runs through: `ShoppingToolExecutor` for a shopping agent or `MerchantToolExecutor` for a merchant agent. The subclass is where a deployment supplies its own `domain_error` mapping or its own result wording.

```python
class MyExecutor(ShoppingToolExecutor):
    ...  # own domain_error mapping or result wording
```

You then pass `executor_class=MyExecutor`. The argument is accepted by `ShoppingAgent` and `MerchantAgent`, by the SDK toolsets, and by the MCP servers' `build_server`, so it is available on all three paths.